Should a post-upgrade checklist include relabeling? A developer at a hiking gear retailer is writing one, because store teams upgraded their claude.ai projects at different times, some in November 2026 and some in December.

An upgrade archives the classic project and creates an upgraded project with its own ID in the new projects experience. The upgraded project normally gets the classic project's tags. The exception concerns timing: projects upgraded on or before November 30, 2026, might need their tags added again.

His checklist can single out the November group. For each of those, he checks the upgraded project's tags and adds any missing ones through the project tag endpoints (beta, header `ce-project-tags-2026-10-09`). He uses the upgraded project's ID for this, because a tag set with the classic ID after the upgrade stays on the classic project.